After a customer leaves a virtual styling call and comes back, the retail company's iPhone app handles each event twice. Andre, who maintains the app, also has a deployment update scheduled and wants to avoid new surprises.

Both concerns fall under the cleanup and upgrade step of the Video SDK iOS 5-Minute Preflight Runbook, part of the Zoom plugin in Anthropic's knowledge-work-plugins repository. For a Zoom Video SDK iOS app, it advises leaving or ending the session and releasing helper/client resources. It also says to remove listeners, and gives the reason: to avoid duplicate callbacks on rejoin. That matches what Andre is seeing, so his leave path is the place to look.

For the update, the runbook says to re-check SDK version compatibility before deployment updates. Its decision tree links inconsistent behavior after an update to a wrapper/native SDK version mismatch.